Among the current Claude models with always-on adaptive thinking, 1M tokens of context and 128K of output, the lowest base price is $2 input / $10 output per million tokens, for Claude Sonnet 5.6. At $4 / $20 sits Claude Opus 5.6; both default to `medium` effort on the Claude API and have an October 2026 reliable knowledge cutoff. The $8 / $40 tier, with `high` default effort and a June 2026 cutoff, is Claude Fable 5.2. Effort is the parameter that steers how much these models think.